When a stationery brand ends its contract, the developer at a product-photo captioning service archives the brand's workspace, deletes its user profile, and then looks for a way to clear the brand's encryption key from the records. No delete succeeds.

That result is expected with Enterprise Frontier Safeguards (EFS) on Claude Platform. Attaching a customer's key to a linked workspace is permanent. The vendor can't delete Anthropic's record of the key, even with the workspace archived and the user profile deleted.

The decision point comes earlier, before the linked workspace is created with the key selected in the Claude Console or passed as `external_key_id` through the Admin API. A customer key is optional in this setup, so the vendor can leave it out. If it is included, the vendor first confirms that the key's cloud account really belongs to the customer.